Deciding whether a GitHub Actions run may call the Claude API through Workload Identity Federation takes details about that run, and GitHub puts them in the signed identity token. A push by `octocat` to `refs/heads/main` in `your-org/your-repo` is described by `event_name` (`push`), `actor`, `ref`, `repository` and `repository_owner` (`your-org`), along with `sha` and `workflow`. These fields are token claims, sitting beside `iss`, `sub` and `aud`. They are what an Anthropic federation rule matches against when it determines who can authenticate.